A sports site streams match recaps from Claude and lists two backup models for declined requests. The developer wonders whether an error from the first backup will break the reader's stream, and whether she needs a loop to try the second one herself.

No loop is needed with the client-side refusal fallback middleware, a beta feature of the Python, TypeScript, C#, Go, Java, PHP and Ruby Claude SDKs that retries refusals on an ordered list of entries. During streaming, a fallback request that fails is skipped. The credit token that came with the refusal carries over to the next entry. When all entries fail, her code receives the refusal, so it should check for `stop_reason: "refusal"`. This describes streams only: for non-streaming requests, the handling of a failed retry varies by SDK, and Python, TypeScript and Java raise the error.